**I'm new to Claude Code. I asked it to remind me at 3pm to push a branch, and the reminder showed up a little before 3. Can I make it more precise?**

Yes: choose a different minute. A reminder like that is a one-shot session-scoped task, which fires once inside your Claude Code session and then deletes itself. When such a task is set for `:00` or `:30`, it can run as much as 90 seconds early. This is part of jitter, which keeps many sessions from calling the API at the same moment.

If the timing matters, use any minute other than those two. The cron expression `3 9 * * *`, which means 9:03am, is one example. For your case, ask for 3:03pm.